**Two blank cells in a feature catalog**

A platform engineer at a podcast hosting company keeps a wiki table of the Claude API features that product teams might adopt. Each row records release status and data retention eligibility. A team that wants `claude-opus-5-6` to reason through episode analytics before answering asks for a new row.

The feature for that row is thinking, the work Claude does before it answers. Its status is stable. It is also eligible for zero data retention (ZDR), with a qualification that belongs in the table: restrictions apply to Covered Models. The entry should read "ZDR eligible; restrictions apply to Covered Models" rather than a bare "yes." To know how this applies to a particular model, the engineer needs to check whether that model is a Covered Model and what the restrictions are.